**Q: Our central IT folks handle all the Claude questions at my company, but they aren't Admins or Owners. How do we get them through to Anthropic's human support?**

Designate them in a group through organization settings. On the Claude Enterprise plan, the Support contacts setting grants human support access to members of the groups you select, and a central IT team is a typical example of additional users to add this way. The group has to exist first, either synced from your identity provider through SCIM or created manually. A Primary Owner or Owner then selects that group in the Support contacts section, with the feature toggled on, and saves. Users outside the designated support contacts get AI support.